A container image for a car-rental fleet assistant is nearly finished, and its dependency list contains only the Anthropic Python SDK. The process in that image has to hand the agent's requests to an internal Model Context Protocol (MCP) server that knows vehicle locations, and the developer is unsure what else to install.

That process is the worker of a self-hosted sandbox in Claude Managed Agents (beta). A worker accepts runnable tools, and the SDK's client-side MCP helpers turn an MCP server's tools into that form. The helpers depend on an MCP SDK sitting next to the Anthropic SDK, so the Python install line is:

```bash
pip install "anthropic[mcp]" "mcp>=1.24"
```

With both installed, `async_mcp_tool()` from `anthropic.lib.tools.mcp` converts each listed server tool into something the worker can register.